**We roll out manifests with `kubectl apply`, not `helm install`. The tunnel setup talks about Helm and Docker Compose, so which steps are ours?**

Use the Helm steps. For the Claude Enterprise MCP tunnel stack, deployments that use `kubectl apply` or Argo CD follow the Helm instructions, except where a section or tab names their tool specifically. In that case, follow the version written for your tool.

Editing is also only part of the job. Whenever you change a setting on an install that is already running, such as `log_level` or `upstream.allowed_ips` for `mcp-proxy`, you must apply the change afterward.